**FAQ for an audio and video app built on Claude's code execution tool**

This app uploads clips through the Files API, has Claude process them in the code execution sandbox on the Claude API, and downloads the results.

**Are the downloaded clips marked in any way?**
Yes, when the format is supported. Media that Claude produces in the sandbox carries C2PA Content Credentials once it is downloaded through the Files API on the Claude API. Supported audio formats include MP3, WAV, FLAC and M4A, and video formats include MP4 and MOV. Cover art is covered too, in formats that include PNG, JPEG, GIF, WebP, TIFF, HEIC, AVIF and SVG.

**What about show notes saved as text, PDF or an office document?**
Those stay unsigned, because none of them is a supported format for signing.

**What does the credential say?**
It is a cryptographically signed manifest embedded in the file's metadata. Anthropic is named as issuer, a timestamp is included, and the action description reads: "Claude provided this file at the request of a user and may have created or modified the file contents." Nothing about the developer, the organization or the request is recorded.

**Does uploading a clip alter it?**
No. Uploads are stored exactly as sent, and Content Credentials already in an uploaded file remain there.

**How can we check a downloaded file?**
Inspect it with any C2PA-compatible tool. The open-source c2patool command-line utility is one option.

**We transcode WAV to MP3 before publishing. Does the credential survive?**
It doesn't. Format conversion and re-encoding remove it, as do screenshots and metadata-stripping tools. For that reason, a file without a credential may still have been produced with Claude.